To learn how a dynamic workflow run ended in a Claude Managed Agents session (beta), branch on one field before reading anything else. A workflow that reached its end reports `completed`, whether or not its work was successful. A run halted by the agent, or cut off by archiving the session, reports `stopped` with no indication of the cause. One that was unable to finish reports `error`. Keep a default branch for values you don't recognize, since the set can grow; such a run is still over. The field is `result.type` on `workflow_run.status_ended`, always a run's last status event.